**Q: I'm a Workspace Admin in our second Slack workspace, so I can hook it up to Claude Tag myself, right? We finished the initial setup on our main workspace a while ago.**

Only if you also hold the right role on the Claude side. Adding another workspace pairing (the link that lets `@Claude` run in a Slack workspace under your Claude organization) after Claude Tag setup requires two roles. You must be an Owner in your Claude organization, and you must be a Workspace Admin, or a Grid Org Admin, in the Slack workspace being added. Your Slack role satisfies the second requirement, so check whether you are an Owner in the Claude organization before you start.